**Values of `enduser.id`**

`enduser.id` identifies the signed-in user in the OpenTelemetry export of Claude Desktop on third-party (3P), and its value depends on the sign-in:

- A sign-in with identity claims, such as Workforce Identity Federation or Google sign-in on Google Cloud's Agent Platform, gives the identity from the provider's claims, normally the email address.
- A credential method without claims gives the Claude account's email address on a device managed from the Enterprise Admin Console.
- A method without claims on other devices gives the operating-system login name.

Methods without claims include a static key, a credential helper, an application default credentials file, in-app AWS sign-in and a named AWS profile.